# Briefing for the Reviewing Lawyer: Sources and Requirements in a `/policy-diff` Output

Output from the regulatory-legal plugin (Anthropic's anthropics/claude-for-legal repository) is a draft for attorney review. When the draft comes from `/policy-diff`, the skill that compares a regulatory change with indexed policies, three of its rules shape what the lawyer sees.

**You decide on weaker sources.** Under the "no silent supplement" rule, Claude is to stop and ask when the regulatory text is partial or ambiguous and the fuller rule isn't available from the indexed source. It must not quietly complete the text from web search or model knowledge. You are offered four options: paste the full text, point to the primary source, allow a web search, or stop. Web results should be checked against the issuing authority before anyone relies on them.

**Each citation shows its origin.** Regulatory citations, cross-references and policy excerpts all carry a tag, and the skill forbids stripping or collapsing the tags.

| Tag | Origin |
|---|---|
| `[<regulator or research tool>]` | A primary source, policy library or MCP |
| `[web search — verify]` | Web search |
| `[model knowledge — verify]` | The model's training data |
| `[user provided]` | Text the user pasted in |

Check the `verify` items first, because they carry higher fabrication risk.

**Requirements should be concrete.** Step 1 lists each discrete new or changed requirement in a table giving its number, the requirement, the effective date and the citation. An entry reading "Enhanced disclosure requirements" falls short of the skill's standard. One in the form "Must disclose X in Y format at Z point in the flow" meets it.